**Where to start when building an agent**

A developer who wants to build an agent with Claude has to pick which part of Claude Platform to build it on. The decision begins from a default, and that default is Claude Managed Agents rather than the Messages API. Two conditions are worth knowing at the outset: the product is currently in beta, and it may not be offered on the platform that the developer uses.